A 401 error is what a script receives on its next request after its Claude for Government admin API key is revoked. The cutoff is immediate and permanent, so identify the right key first by matching its last characters against the **Key** column. That list is under **Settings > Admin API keys** in the organization admin portal, where clicking **Revoke** in the key's row and then **Revoke** in the dialog finishes the job.